**Q: If I use the Claude Security plugin in Claude Code to scan my feature branch, I figure it will also flag older vulnerabilities elsewhere in the repo. Is that how it works?**

A: No. The plugin's scan of changes is a security review of the diff, and it reports only flaws that the change takes part in. Everything else is left to a scan of the codebase. Effort is the setting for how much work a scan does, and for a feature-sized change the plugin's README advises choosing `high`:

```
/claude-security scan my branch at high
```